**Policy files for AWS, Google Cloud and HashiCorp Vault**

`aws-secrets-manager-policy.json`, `hashicorp-vault-policy.hcl` and `gcp-secret-manager-role.yaml` ship in the `iam/` directory of the self-hosted Claude Managed Agents archive. They grant the server access to its secret manager through one identity, confined to the name prefix reserved for its secrets.

* **AWS Secrets Manager and HashiCorp Vault:** Replace the placeholders in the policy file, then attach the policy to the identity that the server runs as.
* **Google Cloud Secret Manager:** Run the commands found in the comments of the YAML file.